**Exact or prefix matching on a JWT subject (Claude API)**

A trailing `*` decides how a Claude API federation rule treats the subject of a verified JWT. Without it, as in `repo:my-org/my-repo:ref:refs/heads/main`, the token's `sub` claim must equal the value exactly. With it, any `sub` that begins with the text before the asterisk matches. Both behaviors come from the same field, `subject_prefix` inside the rule's `match` object, whose maximum length is 1024 characters.